**My extraction instructions run about 300 tokens and I send them on every Claude Haiku 5.5 call. Can prompt caching handle something that small?**

Not at that size. On Claude Haiku 5.5 (`claude-haiku-5-5`), a prompt needs at least 512 tokens to be cacheable, and 300 falls below that minimum. Check how you arrived at your number, though. Claude Haiku 5.5 uses the newer tokenizer shared with Claude 4.7 and later models, so identical text counts as approximately 30 percent more tokens than it did on Claude Haiku 4.5. For prompts that qualify, cache reads on Claude Haiku 5.5 cost $0.01 per million tokens for prompts up to 100,000 tokens and $0.05 per million for longer ones.